**My understanding is that the Claude Academy connector only ever gives me a link to the course. Is that right?**

Not in every app. Where the app supports it, the Claude Academy connector displays a course, tutorial, or other item from Anthropic's learning site as an interactive card that you can read in place, and the card includes images. If the card is for a course, picking one of its lessons usually opens that lesson in the same card. Apps without card support work differently: they receive the item's text together with its link. So even in the plainer case you get the text as well as the link, and in supported apps you read the material inside the card.